# Scenario Notes: Protecting, Reviewing and Automating a Codebase

Three short scenarios illustrate advice from the claude-automation-recommender skill, a read-only skill in the claude-code-setup plugin (anthropics/claude-plugins-official) that suggests Claude Code automations.

## Scenario one: files that should not be edited

A repository contains `.env` files and lock files. The skill's answer is hooks, which are automatic actions on tool events, and specifically PreToolUse hooks: one that blocks `.env` edits and one that blocks lock file edits. If the repository also holds security-sensitive code, the recommended PreToolUse hook requires confirmation.

## Scenario two: quality gaps that need a specialist

A frontend-heavy application is performance critical and needs more tests. Each trait maps to a subagent, a specialized reviewer or analyzer that runs in parallel. The skill recommends ui-reviewer for accessibility review of frontend-heavy code, performance-analyzer for bottleneck detection in performance-critical code, and test-writer for test generation. Because the skill's report includes only 1-2 recommendations per category, it would list the most valuable of these three.

## Scenario three: work that runs in a pipeline

A team wants lint errors fixed in a pre-commit hook and wants structured output in CI. For automated pipelines the skill recommends headless Claude, run with `claude -p`. Its pre-commit hook example names the Edit and Write tools through `--allowedTools`:

```bash
claude -p "fix lint errors in src/" --allowedTools Edit,Write
```

Its CI example requests structured output and pipes it to another command:

```bash
claude -p "<prompt>" --output-format stream-json | your_command
```